**What error handling should a Claude Tag Bundle client have for an organization on a customer-managed encryption key?**

Plan for several responses. When an organization uses a customer-managed encryption key (CMEK), a request that adds to a Bundle through the Claude Tag API (beta, Claude Enterprise organizations only) returns one of three errors:

* `403` with `compliance_configuration_restricted`
* `400` with `cmek_operation_unsupported`
* `400` with `cmek_not_ruled_out`

A request that only removes can return `403`. Reads aren't subject to the restriction checks, but that doesn't guarantee success: a CMEK organization can receive a `403` without any `error_code` on any request. Your client shouldn't assume that the field is always present.